**Seven possible values for a memory tool's `name` and `type`**

Seven strings can identify a memory tool when Terraform reads a Managed Agents agent on Amazon Bedrock: "memory_append", "memory_delete", "memory_list", "memory_read", "memory_search", "memory_str_replace" and "memory_write". Any entry's `name` takes one of them, and its `type` has the same list of available values. The entries in question are those of `configs` under `tools.memory_toolset_20261030`, exposed by the `anthropic_beta_bedrock_agent` data source in the public beta Anthropic Terraform provider, `anthropics/anthropic`.

```text
tools.memory_toolset_20261030.configs.name
tools.memory_toolset_20261030.configs.type
```